# Claude Models on Google Cloud (Anthropic managed): the Python client

The Anthropic Python SDK includes a client named `AnthropicGoogleCloud`, which connects to the offering called Claude Models on Google Cloud (Anthropic managed). Through it, Google Cloud serves the full Anthropic API: Messages, Models, Batches, Files, Admin, and every beta surface. Two things move to Google's side. The caller proves its identity with Google Cloud IAM credentials, and billing flows through Google Cloud Marketplace.

Model naming stays as it was. A request made with `AnthropicGoogleCloud` uses the same first-party model identifiers as a request made with the `Anthropic` client, so `model="claude-haiku-5-5"` is the right string in both and no Google-specific name has to be looked up.

Authentication is where the two clients part ways. `AnthropicGoogleCloud` uses Google credentials only. It never reads `ANTHROPIC_API_KEY`, `ANTHROPIC_AUTH_TOKEN`, or `ANTHROPIC_BASE_URL`. A machine that already exports those three variables for another program therefore passes none of them to this client: the API key and auth token do not authenticate its calls, and the base URL variable does not redirect them.

Google auth support ships as an optional dependency of the SDK, so it has to be requested by name at install time through the `google_cloud` extra:

```bash
pip install "anthropic[google_cloud]"
```

After installation the class is imported from the top-level package:

```python
from anthropic import AnthropicGoogleCloud
```

A team that wants its Claude usage billed through Google Cloud Marketplace and authorized through IAM, while keeping access to Batches, Files and beta features, is the audience for this client.